**We're planning an upgrade to `anthropic` Python SDK 1.x, and we'd prefer to keep compacting conversations on the client. Is that still an option in the tool runner?**

No. Client-side compaction, which 0.x offered through `client.beta.messages.tool_runner(compaction_control=...)`, is removed in 1.x, and calls that pass the argument break. Server-side compaction takes its place. You enable it on the beta tool runner with `betas=["compact-2026-01-12"]` and a `context_management` edit of type `compact_20260112`.

Budget time for one more check during the upgrade. If the loop around the runner rebuilds `messages` itself, it must append the full `message.content` of each response, compaction blocks included. A loop that copies over only selected blocks has to be changed before you rely on server-side compaction.